The `{region}` placeholder in `https://aws-external-anthropic.{region}.api.aws` picks the Region that receives your Admin API calls for telemetry destinations on Claude Platform on AWS. It also bounds what a call may contain: only workspaces of your AWS account in that Region. Requests are signed with AWS credentials. Permission to manage destinations, and to add a workspace to one or remove it, comes from your IAM policy. The Console on this platform has no Workspace Admin role.